`storage_not_approved`, like the other 400 approval codes in Enterprise Frontier Safeguards (EFS), doesn't appear on every request from an unapproved user profile. Some of those requests might not be refused at all, so a platform on Claude Platform shouldn't use the error to find such profiles. EFS continues to apply to the requests that get through, and the bucket of the workspace holds their safety data.